**My request builder attaches `system` and `tools` to every Claude call out of habit. Which calls on a message thread should carry them?**

Only create requests, meaning those with `"thread": {"type": "create"}`. In the Messages API's message threads beta (header `message-threads-2026-08-12`), the thread retains the `system` and `tools` values from its create request, so continue requests leave both out. Including either on a continue request returns a 400 error, even when the value is `null`.

Keep both values available in your code, though. If a continue request fails with `thread_not_found`, you replay the conversation in a new create request, and that request needs `system` and `tools` again along with the full message history. Make your builder branch on the thread type: include them for create, drop the keys for continue.